**Q: I heard smart reports delegates in Claude Enterprise are basically mini-admins for reports. Can they delete old ones and add other people too?**

No, their powers are narrower than that. Delegates, who run smart reports only for the groups, departments, or cost centers assigned to them, match admins in two respects: they can share their reports with other members of the organization, and they can download them. They cannot:

- run a report on the whole organization or on anything beyond their assigned scope
- see reports that other people ran, unless someone shares one with them
- rename, archive, or delete reports
- open **Manage access** or change who can run reports

Both things you mention, deleting reports and adding people, are off limits to them.